Two agents at a real-estate listings site were set to shrink their history at different sizes: the neighbourhood researcher at 80,000 tokens and the listing editor at 30,000. Both numbers sat in `context_token_threshold`, inside the `compaction_control` argument that version 1.x of the `anthropic` Python SDK removed from `beta.messages.tool_runner()`. Which values carry over?

With server-side compaction (beta), the old threshold becomes the `value` of the `input_tokens` trigger on a `compact_20260112` edit. The researcher keeps 80,000. The editor's 30,000 is below the API minimum of 50,000, so it must be raised:

```python
runner = client.beta.messages.tool_runner(
    ...,
    betas=["compact-2026-01-12"],
    context_management={"edits": [{"type": "compact_20260112", "trigger": {"type": "input_tokens", "value": 50_000}}]},
)
```

The raised number changes the editor's configured threshold, so whoever performs the upgrade should mention it to the team.